**`Unrecognized key(s) in object: 'forward_user_identity'` on a Bedrock upstream**

*The Claude apps gateway exits at startup with `Unrecognized key(s) in object: 'forward_user_identity'`. I added that key to my `provider: bedrock` entry because our proxy fronts Bedrock. Fix?*

An Amazon Bedrock upstream doesn't accept `forward_user_identity`, the option that tells a proxy which developer sent each request. List your proxy as a `provider: anthropic` upstream in `gateway.yaml` instead:

```yaml
upstreams:
  - provider: anthropic
    base_url: https://upstream-gateway.internal.example.com
    auth:
      api_key: ${PROXY_KEY}
    forward_user_identity: true
```

The gateway sends this upstream the Anthropic Messages format, so your proxy has to translate requests for Bedrock. The option needs a gateway running Claude Code v2.1.233 or later, and `base_url` must name a proxy you operate.